**Code review: a launch command for local Claude Code project threads**

A teammate proposed this setup so that threads from a Claude Code project (public beta; a thread is the session Claude starts for each task) can run on their computer in `plan` mode. The command runs inside a git repository.

```bash
claude remote-control --settings ./thread-settings.json
```

```json
{
  "permissions": { "defaultMode": "plan" }
}
```

**Comment 1: the basic approach is right.** Running `claude remote-control` in a folder and leaving it running makes that folder available to project threads through Remote Control. The computer needs Claude Code v2.1.302 or later, and on Team and Enterprise plans an Owner must have turned Remote Control on for the organization.

**Comment 2: auto mode has to be disabled first.** Local threads run in auto mode, where Claude acts in the folder without asking each time. To use another mode, the file passed to `--settings` must set `disableAutoMode` to `"disable"`. Then `permissions.defaultMode` can pick a mode such as `default`, `plan`, or `dontAsk`. The `defaultMode` value may be in this file or in the computer's settings.

**Comment 3: threads share one folder.** Two threads working in the same folder simultaneously can overwrite each other's changes. Since this is a git repository, add `--spawn worktree` so each thread gets its own worktree, a separate working copy, instead of the folder itself. For a single thread, turning on **Worktree** in the folder's options on the **Allow Claude to work in a folder on your computer** card also gives it its own worktree.

**Revised version:**

```bash
claude remote-control --spawn worktree --settings ./thread-settings.json
```

```json
{
  "disableAutoMode": "disable",
  "permissions": { "defaultMode": "plan" }
}
```